Setting up Claude for Excel, an accountant pastes the gateway address from a developer's chat message, path included, and gets 404 Not found. Her company connects the Claude for M365 add-ins through a LiteLLM gateway, an LLM gateway that routes requests to its chosen provider.

A 404 means the add-in could not reach the expected API path. For a gateway, the URL field must hold the base URL only, without `/v1/messages`.

Incorrect:

```
https://litellm.example.com:4000/v1/messages
```

Correct:

```
https://litellm.example.com:4000
```

She removes the path from the URL field. If the gateway is configured with `gateway_api_format: anthropic`, it must also answer `GET /v1/models`, and sign-in stops with an error if that call fails. That part is for her IT team to check.